Marisol runs a landscaping crew and loses every Thursday night adding up timecards before Friday's paychecks. She wants help with the arithmetic but refuses to let software pay anyone without her checking first.

The payroll-prep skill fits both wishes. It belongs to Anthropic's small-business plugin, kept in the GitHub repository anthropics/knowledge-work-plugins, and its job is to get payroll ready to run. It pulls timesheets from Gusto, QuickBooks Payroll or an uploaded spreadsheet, then totals regular, overtime and PTO (paid time off) hours for each person. The run is staged so Marisol approves it line by line before a dollar moves.

In Claude Code, she installs the plugin with these commands:

```bash
claude plugin marketplace add anthropics/knowledge-work-plugins
claude plugin install small-business@knowledge-work-plugins
```